The Claude Managed Agents benchmark behind Anthropic's Haiku pass rates is internal and scripted: 79 tasks across eight areas, including memory, multiagent, and long-context work, with five attempts per task per model. The test supplies the answer to every tool call. Claude Sonnet 4.6 graded each attempt once against the task's checklist, and a pass required all lines marked as met. Claude Haiku 5.5 passed 91% to 93% of attempts in three runs on October 8 and 9, 2026, and Claude Haiku 4.5 passed 63% in one run on October 8. Both results depend on that grader.